**`wait_20261101`: possible system prompt addition**

`wait_20261101` is the type of the Claude API's wait tool, which Claude calls to wait for an async (slow, custom) tool call to produce its result. Listing this tool in `tools` might cause the API to add a short paragraph to the system prompt. The addition isn't guaranteed. When present, it is left out of the input token count, yet it still takes up part of the context window. The application doesn't author or parse the paragraph.